**Q: Checking my understanding of Anthropic's Chat SDK × Managed Agents quickstart: the summary card after a research turn isn't saved anywhere, and it gets rebuilt when I reopen the chat?**

Correct. The card is never stored. It is not an `agent.message` event, so it does not exist in the Managed Agents session's event log, the record from which the quickstart replays transcripts. When a conversation is replayed, the `/api/history` route re-derives the card from that log, using the `agent.tool_use` events and the `processed_at` timestamps for each turn. The quickstart's `skill.md` (in `managed-agents/chat-sdk` of anthropics/claude-quickstarts) calls this "a nice proof that the event log really is the single source of truth."